**Must I upgrade off `claude-sonnet-4-6` before I can use structured outputs?**

No upgrade is needed for that. `claude-sonnet-4-6` supports structured outputs, the Claude Platform capability that makes responses follow your schema. It is one of six supported Claude 4-series models:

- Opus: `claude-opus-4-8`, `claude-opus-4-7`, `claude-opus-4-6` and `claude-opus-4-5-20251101`
- Sonnet: `claude-sonnet-4-6`
- Haiku: `claude-haiku-4-5-20251001`

Two of these IDs carry a date suffix, so copy them exactly. Because all six are earlier than Claude 5.5, read Anthropic's separate guidance, "Structured outputs on Claude 5.5 and earlier". The stop reason that can flag a rare schema mismatch applies to models later than Claude 5.5, so it does not cover these six.